# Worked Example: Adding Captions and Statistics to ZoomEventHandler

`ZoomEventHandler` is the example class in the Zoom plugin's event-handling guide for the Zoom Video SDK for Web. It is built with `client` and `stream`, and its `init()` registers connection, participant, video, audio, share, chat, recording and device handlers, each bound with `.bind(this)`. Transcription and statistics events are absent from that list. Suppose an app also needs captions and a statistics log.

The class's `on(event, handler)` helper calls `client.on` and records the handler in a `Map` keyed by event name. Listeners added through it are therefore removed by `destroy()`, which calls `client.off(event, handler)` for every stored handler and then empties the map.

```javascript
const eventHandler = new ZoomEventHandler(client, stream);
eventHandler.init();

eventHandler.on('caption-message', (payload) => {
  const { text, displayName, done, userId } = payload;
  updateTranscription(payload);
});
eventHandler.on('caption-status', (payload) => {
  console.log(payload.autoCaption, payload.language);
});
eventHandler.on('caption-enable', (isEnabled) => {
  console.log('Captions:', isEnabled ? 'enabled' : 'disabled');
});
eventHandler.on('video-statistic-data-change', ({ data, type }) => {
  console.log(data.encoding, data.fps, data.width, data.height,
    data.bitrate, data.avg_loss);
});
eventHandler.on('audio-statistic-data-change', ({ data, type }) => {
  console.log(data.bitrate, data.avg_loss, data.jitter);
});
```

In `caption-message`, which delivers live transcription text, `done=false` signals an interim result and `done=true` the final one. Of the two status events, `caption-status` passes an object with `autoCaption` and `language`, whereas `caption-enable` passes one enabled-or-disabled value.

Each statistics payload contains `data` and `type`. A video reading with `data.encoding` set to `true` describes sent video, and `false` describes received video. The name `avg_loss` means packet loss in both events. Audio data includes it alongside `bitrate` and `jitter`.